**Picking a primary model when system context must be added later**

If an agent's sessions will need extra system-level context after they start, its primary model has to come from the supported set, because the beta Claude Managed Agents API checks that model alone. The options are versions 5, 5.1 and 5.2 of Claude Fable or Claude Mythos, Claude Opus from 4.8 onward, Claude Sonnet from 5.5 onward, and Claude Haiku 5.5. Claude Sonnet 5 is excluded. The event that depends on this support is `system.message`.